The `--model` argument of `scripts.run_loop`, the description optimization script in the skill-creator skill from Anthropic's claude-plugins-official GitHub repository, should receive the ID of the model powering the current session. Claude is told to take that ID from its system prompt. The reason given is that the triggering test, which checks whether a description makes Claude invoke the skill, should match what the user actually experiences.

```bash
python -m scripts.run_loop \
  --eval-set <path-to-trigger-eval.json> \
  --skill-path <path-to-skill> \
  --model <model-id-powering-this-session> \
  --max-iterations 5 \
  --verbose
```